Promoting a member to admin through the Admin API depends on which credential sends the request, as do inviting, changing and removing admins in a Claude Console organization. Most credentials are either barred or need an exception. One works under two conditions: its holder is an admin, and, where IP allowlisting is turned on, the request comes from an allowlisted address. That credential is the access token issued by signing in with the `ant` CLI.